Step 2 of the vendor-agreement-review skill in Anthropic's commercial-legal plugin is the deal-breaker check. Claude is told to look first for the playbook's "one thing", the term the team will not accept. If it is present, the memo carries this block:

```markdown
## ⛔ DEAL-BREAKER PRESENT

**Section [X.X]** contains [the deal-breaker]. Per the team playbook, this is a
hard no. Recommend:

- [ ] Push back — propose [specific alternative language]
- [ ] Walk — if counterparty won't move, we don't sign

Detailed review below is provided for completeness but is moot unless this is
resolved.
```